`token_type` identifies the kind of token behind a cost row from `GET /v1/organizations/analytics/cost_report`, the legacy report for Claude Enterprise plans (API key scope `read:analytics`). It is set when `group_by[]=token_type` and `cost_type=tokens`, and it is null otherwise. Five values exist:

- `cache_creation.ephemeral_1h_input_tokens`
- `cache_creation.ephemeral_5m_input_tokens`
- `cache_read_input_tokens`
- `output_tokens`
- `uncached_input_tokens`